**Q: I just want to archive one of my agent deployments from the terminal. Do I have to build some JSON payload, or is there a quick curl for it?**

No payload is needed. Archiving a Managed Agents deployment (beta) on the Claude API is a POST with no body, and the deployment is identified in the URL. Set `DEPLOYMENT_ID` and `ANTHROPIC_API_KEY` in your shell, then run:

```bash
curl https://api.anthropic.com/v1/deployments/$DEPLOYMENT_ID/archive \
    -X POST \
    -H 'Content-Length: 0' \
    -H 'anthropic-version: 2026-10-21' \
    -H 'anthropic-beta: managed-agents-2026-04-01' \
    -H "Authorization: Bearer $ANTHROPIC_API_KEY"
```

`Content-Length: 0` declares the empty body, and your API key travels as a bearer token in the `Authorization` header. This command targets `api.anthropic.com`; Claude Platform on AWS and Google Cloud (Anthropic managed) use other URLs and credentials.